During an incident Dana halted everything on the sandbox host, and now a colleague asks her to bring back just his session with its files. In the openshell-policy reference from `anthropics/claude-quickstarts` (Claude Managed Agents on NVIDIA OpenShell), neither part works as he hopes.

`agentpolicy resume` lifts only the stop with the same scope. After `stop --all`, running `resume --session` leaves that session stopped.

His files will not return either. A sandbox that a stop locked down is replaced, not reused, when its session next runs. The new sandbox starts from the current starting policy of the profile, meaning that kind of agent, so the rules the session had been granted and everything in its `/workspace` are gone. While a stop stands, promote, which turns used grants into a diff of `policy.yaml`, also leaves the covered sessions' grants out.